Noor maintains a library's reading-recommendation agent and notices that a long session keeps working from the instructions it began with. That comes from how the TypeScript Agent SDK treats `systemPrompt`: a session records the prompt on its first request and reuses it afterwards.

Setting `snapshot: false` changes this, so the prompt is rebuilt on every request. A plain string has nowhere to carry the field, so a custom prompt needs the `{ type: 'custom', prompt }` form:

```typescript
options: {
  systemPrompt: {
    type: "custom",
    prompt: "You recommend books from our catalogue.",
    snapshot: false,
  },
}
```

The field also fits the preset object for Claude Code's system prompt: `{ type: "preset", preset: "claude_code", snapshot: false }`. Both the `{ type: 'custom' }` form and the `snapshot` field require TypeScript Agent SDK v0.3.257 or later.